The binder-gauntlet back-tests in Anthropic's anthropics/life-sciences repository computed the instability index, a sequence-based descriptor, for a panel of public reference proteins. Among the sixteen that are marketed or clinical, values ranged from 11.5 to 65.1, and ten exceeded the textbook cut-off of 40. The page's instruction for a miniprotein design dossier follows from that result: "Show it because reviewers ask; do not act on it."